**Q: I'm trying to move a user to a different seat tier in Claude for Government. I can see the tier in the dropdown but can't pick it. What's blocking me?**

Look at how the tier is labeled in the **Seat tier** dropdown on the user's card, because two labels mean a tier is unavailable. A seat tier is what sets a person's allowed models and usage limits, and your organization needs an available seat on a tier to put someone on it.

If the tier is marked **(at capacity)**, it has no seats remaining and can't be selected. If it appears under **No seats in this organization**, it stays unselectable until your Claude for Government organization is given seats on that tier.